**Checking whether a Claude model works with an advisor setup**

Nineteen models appear on the support list, and the working model (executor) and consulted model (advisor) need to make a valid pair. From Haiku: `claude-haiku-4-5-20251001` and `claude-haiku-5-5`. From Sonnet: `claude-sonnet-4-6`, `claude-sonnet-5`, `claude-sonnet-5-5` and `claude-sonnet-5-6`. From Opus: `claude-opus-4-6`, `claude-opus-4-7`, `claude-opus-4-8`, `claude-opus-5`, `claude-opus-5-5` and `claude-opus-5-6`. From Mythos: `claude-mythos-preview`, `claude-mythos-5`, `claude-mythos-5-1` and `claude-mythos-5-2`. From Fable: `claude-fable-5`, `claude-fable-5-1` and `claude-fable-5-2`. These are the models supported by the Claude API's beta advisor tool.